**Q: If I don't set effort at all for Claude Fable 5.2, what do I get? And is that a sensible place to begin?**

On the Claude API, Claude Fable 5.2 defaults to `high` effort, the setting that controls how much the model thinks, how many tool calls it makes, and how much time and tokens a turn takes. `high` is also the recommended starting point, so leaving the default in place for your first tests is reasonable.

From there, your use case decides. Run your own evals, meaning test cases that reflect your real workload, at neighboring levels. Go down to `medium` or `low`, or up to `xhigh` or `max`, according to what those results show.